Two students share a repository for a campus lost-and-found bot. To get started fast, one of them pasted the secret credential straight into the code and pushed it. Some time later, calls to the Claude API fail with a 401 `authentication_error`.

A Claude API key written into code can leak and lead to a 401, and a revoked or deleted key is among the causes of that status. The error is not retryable, so waiting does not help. The key belongs in an environment variable, outside the codebase:

```bash
export ANTHROPIC_API_KEY="your-key"
```

One detail matters when setting this up. If `ANTHROPIC_AUTH_TOKEN` is also set, the API key wins over the token, so a stale key fails even when the token is valid. The students unset whichever one they do not mean to use.